**Setup advice for a temporary failure, before Claude Code v2.1.251**

A network error, timeout or temporary server error during Claude Code's GitHub clone check is something a retry can clear and GitHub setup can't. Earlier than v2.1.251, though, Claude Code still pointed users toward setup in that situation. If launching a cloud session from a local repository failed at the bundle upload while the GitHub check failed only transiently, the error ended with `Please set up GitHub on https://claude.ai/code`. From v2.1.251, the same situation ends with "The GitHub App preflight failed transiently" and advice to retry in a moment.